**Q: Folder with labeled documents inside. Will the label list stop Claude from moving or deleting it?**

No. Claude Desktop's local Microsoft 365 connector can block content by Microsoft Purview sensitivity label when you list the labels in the `sensitivityLabels` field of its entry. The connector normally checks an item's label before it gives the item to Claude or changes the item. Folder operations are an exception: when Claude moves, copies, or deletes a folder, the files inside aren't checked against the list. A folder that holds a Word document with a listed label can therefore be moved, copied, or deleted without the list blocking the request because of that document.